**Building a shortlist: Claude models for a long-transcript summarizer**

A team is writing a Python service that summarizes very long meeting transcripts. They have two requirements: the model must support adaptive thinking, and its context window must hold at least 200,000 tokens. That is a "which models support feature Y" question, which the Claude Models API is meant to answer, and the answer can be computed at runtime so the service selects a model by capability.

With `client` as a Python SDK client, one comprehension produces the shortlist:

```python
[m for m in client.models.list()
 if m.capabilities and m.capabilities.thinking.types.adaptive.supported
 and (m.max_input_tokens or 0) >= 200_000]
```

The first line loops over the page object itself. That object auto-paginates, so the filter runs across all models, and `.data` must stay out of the expression.

On the second line, `m.capabilities` is tested before anything beneath it is read. The path then goes through `thinking.types` for a reason. The `thinking` capability carries an overall `supported` flag and also one flag per thinking type, and these can disagree. Claude Opus 4.8 (`claude-opus-4-8`) illustrates this: thinking as a whole is supported and `adaptive` is supported, yet `enabled` is not. A service that depends on one type has to check that type's own flag.

The last line compares `max_input_tokens`, the integer context window, with the threshold, and `or 0` supplies a number if the field has no value. Should the team later need a floor on summary length, the field to compare is `max_tokens`, the integer maximum of output tokens.